**An admin API on the same port**

Suppose an admin API listens on the port of the token endpoint and trusts requests from the network of a self-hosted Claude Managed Agents deployment. The operator needs to be told, and the same goes for such a service on the MCP server's ports. The authorization server's administrator makes this disclosure together with four items: exact issuer URL, token endpoint, scope names, and any client ID. This handoff is the seventh and final step of trusting the deployment for workload authorization grants.